For a week, a developer of a grant-writing tool has been rewording the system prompt to make Claude Opus 5.6 reason more about budget narratives. She also added a test that fails whenever a response arrives without visible reasoning.

She started with the secondary control. Under adaptive thinking, where Claude decides per request whether to think, effort is the main control and is set first. The levels are `low`, `medium`, `high`, `xhigh` and `max`, and each one changes both how often Claude thinks and how deeply. Prompt guidance comes afterward, if Claude still thinks too little or too much at the chosen level.

Her test needs to go as well. No effort level guarantees a thinking block, not even `max`, so the tool has to accept responses that contain one and responses that don't.